**Code execution in Chat (Claude Desktop on 3P)**

Chat in Claude Desktop on third-party (3P) gives Claude no shell access to the host, so Claude can't run code on the user's machine directly. What happens with the sandbox virtual machine (VM) depends on advanced file analysis, the feature that lets Claude run code against attached files. With the feature off, the sandbox VM is never started for Chat. With it on, code runs only inside the sandbox and never on the host itself.